**Q: How do I pin a model to one AWS account in the Claude apps gateway so failover never sends it elsewhere?**

Give the model a custom id, one that isn't a built-in model name, in the `models` block of `gateway.yaml`. Put only the name of your `assume_role` upstream in its `upstream_model` map:

```yaml
models:
  - id: restricted-claude-opus-4-8
    upstream_model:
      bedrock-isolated: us.anthropic.claude-opus-4-8
```

Here `bedrock-isolated` is the `name` of an Amazon Bedrock upstream that assumes a role in another account (Claude Code v2.1.281 or later on the gateway). For an id like this, the gateway skips every other upstream, so neither the request nor the token count for an aborted request can fail over to another account. Requests for built-in model names can still reach `bedrock-isolated`, so list it last unless its account should serve those too.